# Questions admins ask after changing Claude Tag access

These answers apply to Claude Tag in Slack, where adding connectors and bundles takes the **Owner** role or the **Claude Tag Admin** permission. Agent Proxy is the component that injects Claude's credentials at the network boundary.

**I edited a domain entry. Do running threads see it?**
Yes. Agent Proxy begins applying an edit to a domain entry or a credential within about a minute after you save, and existing threads are covered along with new ones.

**What happens to a request I never allowed?**
Agent Proxy blocks it if no credential, no domain entry, and nothing in the environment's network access matches. GitHub API requests and git operations fall outside that rule, since a separate GitHub proxy handles them.

**Can a domain entry open a private IP address?**
Not in an Anthropic-hosted environment. Private IP ranges and cloud metadata endpoints stay blocked there whatever you configure.

**Why is the option to connect a different credential unavailable in one channel?**
The credential can't be changed at that place, for instance because a channel rule brings the service there. The row itself says why it is unavailable.

**I sent a setup link from a channel's connect form. Is the job done once my teammate submits the secret?**
No. The submitted credential waits for your approval on the **Requests** tab. If the link was for a custom connector or for a credential that replaces one, the channel also doesn't switch by itself, so you must select the new credential for that channel under **Assign access** on the connector's page. The same holds for a workspace. Setup links work only for the Bearer and Basic credential types and can't carry path prefixes.